Malik builds the internal reporting warehouse at a university and is drafting a lookup table to translate between labels in usage data and labels in spending data. For the product column, the table is unnecessary.

The `product` field in the Claude API's beta organization analytics rows uses the canonical Cost & Usage product names. There are five: `chat`, `claude_code`, `cowork`, `office_agent` and `chat_cowork_unified`, the last being Chat and Cowork unified (Cowork's features inside claude.ai chat). Malik can define one list of these values for his schema. When a row's product is `office_agent`, its per-surface breakdown is in that row's `office_metrics`.

Not every endpoint emits all five. `GET /v1/organizations/analytics/plugins` returns only `cowork`, `claude_code` and `chat_cowork_unified`, and the field appears only when the request groups by `product`.